**Q: Someone told me Claude Opus 5.5 gets worse when `max_tokens` is 128,000. True?**

The numbers behind that claim are real, but the cap isn't the explanation. On Anthropic's internal repository-task benchmark, at default effort and list prices, Claude Opus 5.5 solved 75.6% of tasks at 64,000 ($5.38 USD per solved task) and 68.9% at 128,000 ($5.94 USD). No attempt was cut off at either setting, so the cap does not account for the gap in score or cost, and each figure comes from one run. A low cap is where harm was visible: at 16,384, the cap ended 25% of attempts and the model solved 57.6%, for the same $5.38 USD per solved task as at 64,000.